The marketing lead at a language school rarely tests new ad wording, because writing lines and counting characters uses up the hours she has. She also wants new text to reflect what has already worked.

Austin Lau, a growth marketer at Anthropic, built a Claude Code workflow for Google's responsive search ads that deals with both concerns. It helps brainstorm and create upload-ready ad copy, and it uses existing campaign and ad performance data to help inform which types of messaging resonate with prospects. According to Anthropic's January 2026 article, the workflow saved hours per week on copy creation and character validation. The article says the time freed from those mechanical tasks let Lau run more copy experiments and iterate faster on what actually performs best.